Holding an agent loop until the user replies, while a modal displays the question and its options, calls for a hook tied to that specific action. A dedicated tool gives the harness (the code that handles Claude's tool calls) that hook, with typed arguments it can render. Claude Code gets this behavior by making question-asking a dedicated tool, which illustrates promotion for custom UI rendering in Claude API agent design.